**Q: Our company is on a Claude Team plan. I figured anyone on the team could start using Fast mode with Claude Fable 5.2 straight away, with nothing to set up. True?**

No, there is a step before that. A Team or Enterprise Owner has to turn Fast mode on first, so ask your Team Owner to enable it before you try it. The second thing to know is how it is paid for: on subscription plans, Fast mode for Claude Fable 5.2 runs on usage credits. Anthropic stated both conditions on November 9, 2026, when it announced that Fast mode, which raises output speed by up to 2.5 times, was available for Claude Fable 5.2.